**A slow export moves out of the foreground**

Nikhil, a data engineer, calls a reporting tool from Claude Code through an MCP server, a program that supplies tools to Claude. The export takes about four minutes. At the two-minute mark the call leaves the foreground, although his next step depends on the result.

Claude Code moves a still-running MCP tool call to a background task after a set time. `CLAUDE_CODE_MCP_AUTO_BACKGROUND_MS` controls that time in milliseconds, with a default of 120000, or 2 minutes. Nikhil allows five minutes:

```bash
export CLAUDE_CODE_MCP_AUTO_BACKGROUND_MS="300000"
claude
```

A value of `0` turns automatic backgrounding off. In an interactive terminal session, `0` has a second effect: it also makes Claude wait for MCP tasks. The variable requires Claude Code v2.1.212 or later.